Someone who wants to pull data out of a website while working in Claude can look to the scrapers, crawlers and automations on Apify Store, which number in the thousands. The connector that offers this, and that claims to cover any website, is named Apify. It appears in the Claude marketplace at claude.com/marketplace/plugins/apify-connector, where it can be added to Claude.